Owen's colleague has published an in-house catalog of Claude Code add-ons for their logistics company. Owen, who reviews tools for the team, is labelling each catalog in use and wonders if the company's own counts as "official".

It doesn't. In Claude Code such a catalog is a plugin marketplace, and its name places it in one of three tiers:

- Official: names such as `claude-plugins-official`
- Community: `claude-community`, `claude-plugins-community` and `healthcare`
- Third-party: every other marketplace

A marketplace that a coworker or Owen's organization publishes is third-party. Claude Code accepts the official and community names for marketplaces sourced from `github.com/anthropics/` repositories.

Owen can run `claude plugin marketplace list` in his shell to print the source each marketplace was added from. The tier doesn't tell him what a given plugin does, so he reviews each plugin before installation in all three tiers.